A bookkeeping startup uses Claude Managed Agents to categorize expenses. Its job runner tidies up by deleting every session as soon as the run ends. A week later a customer asks why a hotel bill was filed under office supplies, and the developer has no session to open. She begins sketching a custom logging layer.

A simpler fix is to stop deleting. A Managed Agents session left in place after a run serves as a debugging record in the Console session viewer, where the developer can go back and examine it.

The runner's cleanup step calls `client.beta.sessions.delete(sessionId)`, and that deletion is permanent. Removing the call from the end-of-run path keeps finished sessions available for later investigation. Deleting can then become a separate, deliberate action for a session that the team has decided it no longer needs.